# Design note: what Claude Code's environment scrub leaves behind

**Context.** Our team runs Claude Code on Linux with `CLAUDE_CODE_SUBPROCESS_ENV_SCRUB=1`. With that setting, Claude Code strips credentials from the environments it hands to subprocesses such as hooks, stdio MCP servers, and Bash commands, so a prompt injection attack has less to read. Claude Code's own API calls are unaffected, since the main process keeps its credentials. The setting should stay unset wherever a subprocess needs a variable that the scrub removes. This note records what still reaches subprocesses.

**GitHub tokens stay.** `GITHUB_TOKEN`, `GH_TOKEN`, `GH_ENTERPRISE_TOKEN`, and `GITHUB_ENTERPRISE_TOKEN` are left in place so that `gh` and scripts calling the GitHub API continue to work. Each GitHub Actions job therefore gets the narrowest `permissions` it needs. Where sandboxed Bash commands should start without a GitHub token, we add a `deny` entry under `sandbox.credentials`.

**Proxy settings stay.** `HTTP_PROXY` and `HTTPS_PROXY` are passed along whole, even with a username and password in the URL. The sandbox can set these two variables itself for sandboxed commands.

**Git configuration stays.** `GIT_CONFIG_COUNT`, `GIT_CONFIG_KEY_<n>`, and `GIT_CONFIG_VALUE_<n>` are kept no matter what they hold.

**Linux adds process isolation.** On Linux the scrub also places Bash subprocesses in an isolated PID namespace, which blocks them from reading host process environments through `/proc`. The cost is that `ps`, `pgrep`, and `kill` can neither see nor signal host processes.

**Warning.** On Linux and WSL2, turning on the scrub can switch off the sandbox's list of credentials hidden by default, so we don't assume that list is active once the scrub is set.